While reviewing a colleague's agent setup, Kwame finds an API key typed straight into the prompt so that the agent can call a command-line tool. He wants the key out of the prompt without breaking the tool.

Vaults in Claude Managed Agents exist for this. A vault securely stores environment variables and credentials for Claude Managed Agents. At runtime the agent accesses secrets such as API keys as environment variables, and it uses them to authenticate CLI tools and other services. Nothing has to be hardcoded into prompts or code, so Kwame can move the key into a vault and delete it from the prompt. Anthropic released environment variables in vaults in public beta on the Claude Platform.